**Q: Can we control which GitHub accounts get linked to our organization in Claude Code on the web?**

Yes, on Team and Enterprise. Claude Code 2.1.334 added a Git providers setting to Claude Code on the web. It lets Team and Enterprise Owners limit which GitHub organizations and which personal GitHub accounts can be linked to their organization. The setting is off by default, so the limit is not in effect until it is turned on. If you want linking kept to, say, your company's own GitHub organization, Git providers is the setting an Owner would use.